A review grid printed or saved as a PDF for a partner meeting loses its supporting quotes unless they are also written into the `Flags` sheet. The reason is that the quotes live in Google Sheets cell notes, which appear on hover but not in print. Comments are not used for them, since a comment is a collaboration thread and a note is a persistent annotation; on export to `.xlsx`, notes become comments. Anthropic's tabular-review skill, in the corporate-legal plugin, sets these rules in its Google Sheets output spec.